Finish the investigation before sending anything back to Anthropic, because there is one chance to answer: the reply closes the case and stays as sent. The deadline is counted in calendar days, 7 of them, measured from the case's `created_at` value. This single, final request is the response to a Safety Case, and tools submit it through the Safety Cases API, a beta part of the Compliance API.